After cloning the Claude Agent SDK workshop repo (anthropics/agent-sdk-workshop, Python), an attendee copies `.env.example` to `.env` and pastes in an API key. Git leaves that `.env` file untracked, and it treats `memory_store.json` and `__pycache__/` directories the same way. No extra setup is needed to exclude these three paths, because the repo already lists them in its `.gitignore`:

```
.env
memory_store.json
__pycache__/
```